# Comparison: A Class I Device and a Class III Device in the Clinical Trial Protocol Skill

Two medical devices can take very different routes through the research step of the Clinical Trial Protocol skill in Anthropic's `anthropics/healthcare` repository.

**The shared start.** Both devices enter the device-specific regulatory research, a branch reserved for interventions whose `intervention_type` is "device". Each is classified in Step 2A.1 and then reaches the pathway decision in Step 2A.2, where the routes separate.

**The Class I route depends on exemption.** The skill tells Claude to check exemption status first. If the device is exempt, work proceeds to Step 3, the FDA Guidance Search. If it is not exempt, Claude carries out the 510(k) Research Track, the same track used for Class II devices.

**The Class III route is fixed.** This device goes to the PMA (premarket approval) Research Track, Step 2A.3a, which no other class uses. There Claude is to search the PMA Database and examine 3-5 approved PMAs, favoring recent approvals. For each one it records the PMA number, device name, manufacturer and approval date. It also notes how the clinical trial was designed (RCT, meaning randomized controlled trial, or single-arm, and the sample size), the primary endpoint with its success criteria, the number and duration of pivotal trials required, and any post-approval conditions.

| | Class I, exempt | Class I, not exempt | Class III |
|---|---|---|---|
| Exemption check in Step 2A.2 | Yes | Yes | Not listed |
| Next destination | Step 3, FDA Guidance Search | 510(k) Research Track | PMA Research Track |

Whichever route applies, the skill's README describes the resulting protocol as preliminary and not an official FDA or IRB determination.